A C++ developer at a tutoring company is filling in startup settings for her first Windows app with embedded Zoom meetings. She wants to know where the web address and language go, and what type the text values take.

These settings live in the `InitParam` structure (declared as `tagInitParam`) of the Zoom Meeting SDK for Windows. The Windows reference in the Zoom plugin, in Anthropic's knowledge-work-plugins repository, declares these fields among others:

```cpp
const wchar_t* strWebDomain;        // "https://zoom.us"
const wchar_t* strSupportUrl;       // Support URL
SDK_LANGUAGE_ID emLanguageID;       // LANGUAGE_English, etc.
RawDataOptions rawdataOpts;         // Raw data options
ConfigurableOptions obConfigOpts;   // Config options
```

The web domain is "https://zoom.us". The language is an `SDK_LANGUAGE_ID` value such as `LANGUAGE_English`. Raw data options go in `rawdataOpts` and configuration options in `obConfigOpts`. String fields are `const wchar_t*`, so they take wide-character strings.